**The plugin directory that moves on every update**

Updating a Claude Code plugin puts the new version in a separate cache directory, which means the install path differs from one version to the next. That makes the directory suitable for reading bundled files such as `package.json` or a server script, and the wrong place for writing state. The variable that always resolves to the current version's install directory is `${CLAUDE_PLUGIN_ROOT}`.

```bash
cp "${CLAUDE_PLUGIN_ROOT}/package.json" .
```